`TaskCreate`, `TaskGet`, `TaskList`, and `TaskUpdate` are Claude Code's task-tracking tools. `TaskCreate` adds a new task to the task list. `TaskGet` retrieves the details of one specific task. `TaskList` shows every task along with its current status. `TaskUpdate` changes a task's status, dependencies, or details, and it also deletes tasks. Only certain models receive these four tools by default, and other models get them when you opt in.